# Support note: who controls what in Claude's Microsoft 365 connector on Team and Enterprise plans

Team and Enterprise plans connect work or school Microsoft accounts only, so several decisions about the connector rest with administrators. This note routes common member reports.

**"Claude can read my mail but can't send or update anything."** The member may not have write actions, the abilities to make changes in Outlook, OneDrive, SharePoint, and Teams. Administrators decide whether a work or school account has them, so the request goes to an Owner or the Microsoft administrator. Members who use a personal Microsoft account on a Free, Pro, Max, or Ultra plan may expect otherwise, because there write actions in Outlook and OneDrive are available on connecting. Per-user limits also apply to write actions.

**"One kind of request returns a permission error."** If the organization approved the connector before Anthropic added a permission, requests needing that permission fail this way. An Owner or the Microsoft administrator follows the steps to approve added permissions.

**"An approval option is unavailable to me."** An Owner or Primary Owner can limit members' approval choices on these plans.

**"Claude asked me before a change even though I chose Always allow."** On Team and Enterprise plans, Claude can still ask before making a change, both at **Always allow** and in **Auto**.

**"I can't find Permission mode."** **Permission mode** is the message box setting with choices such as **Manual** and **Auto**, and not every message box has it. Where the box shows **Chat** and **Cowork**, conversations started in **Chat** lack it, and Claude follows the connector's **Tool permissions** instead. The member finds those by selecting **Microsoft 365** at claude.ai/customize/connectors/yours.